**`error_body()` always returns a dict**

`error_body()` is the helper that parses `auth.claude.com` responses in Anthropic's Python refresh sample for Linked billing customer tokens (Claude Platform OAuth, beta). When `response.json()` raises `ValueError`, or the parsed body isn't a JSON object, it returns an empty dict. The sample's lookups for `"type": "error"` and `"error": "invalid_grant"` can then call `.get()` on the result whatever the response contained.

```python
def error_body(response: httpx2.Response) -> dict:
    try:
        body = response.json()
    except ValueError:
        return {}
    return body if isinstance(body, dict) else {}
```